**When a user hands over only a skill's address**

Suppose a user gives a model the address `skill://acme/billing/refunds/SKILL.md` and nothing else. The model is able to read that Agent Skill (workflow instructions in a `SKILL.md` file, served by an MCP server), and the same holds if the address came from the server's instructions or from a different skill. Having the URI is sufficient. The guarantee rests on a MUST-level rule in the Model Context Protocol's Skills Extension proposal, SEP-2640 (2026-04-23, now a Final historical record): every host application has to be able to load a skill from its URI alone.